Starting a brand-new project, Olu sees that the folder has no shell settings file and no editor folder yet. Could a restricted command simply create one, since nothing is there to protect?

In Anthropic Sandbox Runtime (srt), a mandatory deny path, one of the sensitive locations such as `.bashrc` or `.vscode/` that are always write-blocked, stays blocked even when it does not exist yet. The method depends on the platform.

On Linux, bubblewrap can only deny a path by mounting over it. It covers the missing path with a read-only `/dev/null`, or mounts an empty read-only directory at the first missing intermediate component. Those mount points appear on the host, and `cleanupAfterCommand()` removes them.

On macOS, srt uses glob patterns, which match existing and new files alike.